Some tasks need several tool calls before an answer exists, such as searching a codebase and then running git commands on the matches, yet the calling program still wants one typed object at the end. The Claude Agent SDK handles this with structured outputs. The developer supplies a JSON Schema, the agent picks its tools autonomously, and the findings from all those steps are merged into one response conforming to the schema. The option that turns this on is named `outputFormat` in the TypeScript SDK and `output_format` in the Python SDK. When no valid output remains after the retries, the result is an error.